Named `ant`, Anthropic's command-line tool gives terminal access to the Claude API. Its commands follow the shape of the API itself, since every API resource is exposed as a subcommand. The Messages API, for instance, is called through `ant messages create`:

```bash
ant messages create \
  --model claude-opus-5-6 \
  --max-tokens 1024 \
  --message '{role: user, content: "Hello, Claude"}'
```

Other resources are reached the same way, each under its own `ant` subcommand.